A developer looking for a lower price than Claude Mythos 5.1's $10 input / $50 output per million tokens can keep the same headline specifications. Another model also offers 1M tokens of context, up to 128K output tokens synchronously, always-on adaptive thinking (the model chooses how much to think), an effort default of `high` on the Claude API, and knowledge reliable through June 2026. That model is Claude Fable 5.2, at $8 / $40.